**`McpResourceFile.filename()` and related getters in Java SDK v3**

`filename()` and `mimeType()` on `McpResourceFile` return an `Optional` in v3 of the Anthropic Java SDK. In v2 they returned the value itself, or `null` when there was none.

```java
Optional<String> filename = file.filename();
if (filename.isPresent()) {}
```

The same change applies to `apiKey()` and `awsCredentialsProvider()` on `BedrockBackend`, `detail()` on `CredentialSource`, and `body()` on `HttpRequest`. On `AnthropicBackend`, `apiKey()` and `authToken()` now return `Optional<String>`, matching what `apiKey()` on `AwsBackend` and `BedrockMantleBackend` already did.